To keep a Claude API agent's system prompt as ordinary prose, put it in the body of a Markdown file and place settings such as the name and model in the frontmatter above it:

```markdown
---
name: Summarizer
model: claude-opus-5-6
---

You are a helpful assistant that writes concise summaries.
```

Saved as `agents/summarizer.md`, the file is recognized as an agent because it sits in the `agents/` directory. Running `ant apply agents/summarizer.md` with `ant` CLI 1.30.0 or newer creates the agent from it.